**A pairing session on a booking agent**

Two engineers are reviewing an agent that books meeting rooms through tool use on the Claude Messages API. Its code dates from early 2025.

**Priya:** My booking steps have to happen one at a time. Claude asking for `check_room` and `reserve_room` together breaks my state machine.

**Tomas:** That's parallel tool use, and the API got an off switch on October 3, 2024. Put `disable_parallel_tool_use: true` inside the `tool_choice` field. It isn't a top-level parameter.

**Priya:** So Claude always calls exactly one?

**Tomas:** At most one. Your code still needs a branch for a reply with no tool call.

**Priya:** There's also a comment here saying prefill can't be combined with tools.

**Tomas:** Prefill means you write the start of Claude's response yourself. On January 15, 2025, the API began allowing it when tools are in use, so the comment was probably written before then. Check that your current model supports prefill before you build on it.

**Priya:** And this helper that glues two user messages together?

**Tomas:** It guards against an error that went away on October 8, 2024. After that change, consecutive `user` messages, or consecutive `assistant` messages, were combined into one by the API. The first message also stopped having to come from the `user` role.

**Priya:** Did the original author have to test all this by script?

**Tomas:** No. The Console Workbench added tool use support on November 20, 2024, so tool prompts could be tried there.